**The model is fine, my tools are slow**

*Question:* Profiling my Claude API agent shows most of the wait is in my own tools, especially one report generator. Does Claude just have to sit there until it returns?

**Answer:** Not necessarily. With async tools, your application answers a slow custom tool's call right away, and Claude keeps working while the tool runs. That suits something like your report generator. Three application-side changes also help:

- Cache the results of lookups that repeat.
- Add timeouts to tools.
- Move slow tools off the critical path, the chain of steps that the task has to wait on, where the task allows.

As with other changes to an agent loop, confirm the effect on timing and quality with your eval.